`zoom_events_sessions:read` and `zoom_events_sessions:read:admin` are Zoom classic OAuth scopes described as "View event session information" in the Zoom plugin's classic scopes reference (Anthropic's knowledge-work-plugins repository). Each covers seven Zoom Events APIs: List sessions, Get the session information, List session reservations, List session interpreters, List session polls, Get session livestream configuration, and Get ticket session join token by Event ID and Session ID.